**Worked example: scoring retrieval by hand**

This example applies the retrieval formulas from the Claude Cookbook's guide to retrieval augmented generation (RAG), the technique of fetching document chunks and passing them to Claude as context.

Suppose a question has two correct chunks, A and B. The retriever returns three chunks in this order: X, A, Y. Only A is in both sets, so |Retrieved ∩ Correct| = 1.

**Precision** asks how many of the retrieved chunks were relevant.
Precision = |Retrieved ∩ Correct| / |Retrieved| = 1/3 ≈ 0.33.
X and Y are false positives. A low value like this one signals that irrelevant chunks are coming back, while a high value marks an efficient system.

**Recall** asks how many of all the correct chunks were found.
Recall = |Retrieved ∩ Correct| / |Correct| = 1/2 = 0.5.
Chunk B was missed, so the model lacks part of the information it needs.

**F1 score** is the harmonic mean of those two numbers.
F1 = 2 × (Precision × Recall) / (Precision + Recall) = 2 × (1/6) / (5/6) = 0.4.
The result lies below the plain average of about 0.42, because F1 leans toward the lower input. Its scale runs from 0, the worst performance, to 1, perfect precision and recall.

**Mean Reciprocal Rank (MRR)** looks at position. The first relevant chunk, A, is at rank 2, so this query contributes 1/2. Now add a second query whose first result is correct, contributing 1/1. With |Q| as the number of queries and rank_i as the position of the first relevant item for query i:
MRR = (1/|Q|) × Σ 1/rank_i = (1/2) × (0.5 + 1) = 0.75.
Had B appeared in third place instead of Y, precision and recall would rise, but MRR would stay at 0.75, since only the first correct result counts.